**Q: I'm onboarding a new customer with the TRES Finance plugin for Claude Code. Once the wallet data is collected, how does it check that the balances are right?**

That check is Step 3, Validate Balances, of the plugin's `tres-onboarding` skill, which runs a new entity through eight steps in order. At Step 3 it invokes a dedicated skill called `tres-asset-balance-validation`. That skill compares the balances held in TRES against DeBank for EVM wallets and generates a discrepancy report, and the onboarding instructions tell Claude to review any issues in it with you. Since the DeBank comparison covers EVM wallets, you can skip the step if your customer has none. Reconciliation, Step 4, comes next.